# Glossary: six terms found in Claude Compliance API error bodies

**`read:compliance_user_data`.** This scope opens the Compliance API endpoints for chats, messages, files, artifacts, projects, sessions, organization users, user preferences and group members. It is carried by a Compliance Access Key (`sk-ant-api01-...`) created in claude.ai with the scope selected.

**`delete:compliance_user_data`.** Any `DELETE` on chats, files, projects or code artifacts needs this scope. It is kept apart from the read scope so that a read-only audit key cannot remove content. A Compliance Access Key without it receives a 403 `permission_error`, and the remedy is a new key with the scope selected.

**`read:org_audit`.** This read-only audit scope is accepted by every Compliance API read endpoint, so it appears under `Needed one of:` in scope errors on reads. It grants no deletes.

**`read:compliance_org_data`.** The organization endpoints use this scope, and that includes `GET /v1/compliance/organizations/{organization_id}/settings`. An older scope, `read:compliance_org_settings`, is retired: it authorizes no request, and nobody can select or grant it when creating a key.

**Bare `Not found`.** A 404 with only these two words means that the request did not authenticate or that the path does not exist. Every endpoint can send it, list endpoints included. On the Security posture endpoint it does not signal an authentication failure. A 404 that names a resource or resource type is a different case, in which the ID in the path does not exist or was already deleted.

**Activity type.** A string such as `claude_chat_created` labels a kind of event in the Activity Feed (`GET /v1/compliance/activities`). These strings are the values that the feed's `activity_types[]` filter accepts.